A developer at an engineering consultancy isn't sure that her new screening server can handle the whole company's Claude traffic. She was about to write code that waves most requests through at random.

Inference hooks for Claude Enterprise have sampling built in. Under **Rollout** on the settings page, **Requests inspected (%)** sets the share of requests sent to the AI security server for a verdict. It ranges from 0, which turns inspection off, to 100, which inspects everything.

Each request rolls once for its whole conversation turn, so a single conversation may be inspected on some turns and skipped on others. Requests and files outside the sampled percentage proceed uninspected even when failure handling is **Block the request**. If a prompt that her rules deny gets through during the ramp-up, sampling may explain it.